A user types "read this PDF", and the installed PDF skill stays unused although its summary fits the request exactly. This can happen because basic tools already cover such a one-step job, and agents usually turn to a skill only when a task goes past what they can manage on their own. The picture changes when the work calls for specialized knowledge, such as an uncommon format, an unfamiliar API or a domain-specific workflow. Those are the tasks where careful wording of the Agent Skills `description` field can decide whether the skill is loaded.